During steps 7 and 8 of the `rfq-to-quote` chain in Claude for Manufacturing, an Anthropic plugin, Claude needs guidance on which design path applies, how the internal estimating model is built, how the integrity check works and what happens at the approval gate called Gate 3. The chain's member skills cover other steps, since `rfq-to-quote` performs the design step itself. All four of those topics are gathered in one file that the skill loads at that point: `reference/design-step.md`.